**I grepped Field monitor's frontmatter for `^effort:` and got no match. Does the template skip that setting?**

It sets effort, but your pattern only matches a line with no indentation. In the `agent.md` of the Field monitor quickstart for Claude Managed Agents, `effort` is not a top-level key. The `model` key holds a small object, and `effort` is nested inside it beside the model's `id`:

```yaml
model:
  id: claude-opus-5-6
  effort: low
```

So the agent is configured with `claude-opus-5-6` at `low` effort. The top-level keys of that frontmatter are `name`, `description`, `model`, `mcp_servers`, `tools` and `metadata`. Drop the `^` anchor from your search and the indented line shows up.